IT at a public library asks a developer what to install on the loaner machine she requested. She is prototyping an agent that writes reading-list blurbs and wants the ticket right the first time.

Her prototype runs on the Docker Compose stack for self-hosted Claude Managed Agents, a development setup, so the ticket lists these items:

- **Processor:** x86-64 or Arm, with at least two CPUs.
- **Docker:** the latest version of Docker Engine with the Compose plugin. The command is `docker compose` with a space, not the older `docker-compose`.
- **Tools:** `openssl` and the `ant` CLI, on the same machine that runs Docker.

If IT can only spare a smaller host, she sets `CMA_SANDBOX_CPUS` to its CPU count when she creates the stack's `.env` file. On a single-CPU machine, that line is:

```bash
CMA_SANDBOX_CPUS=1
```